To keep a method such as `POST`, or a port other than 443, working for a host in Claude Tag, name it in the match fields of the rule you add. Left to its defaults, the rule covers `GET`, `HEAD`, and `OPTIONS` on port 443 and nothing more. That rule is an allow domain entry, and on a host that Claude's sandbox environment already permits it can reduce access, including by breaking client certificates. These entries come from the Claude Tag API, a beta for Claude Enterprise organizations.